**Beginner question: we use Claude through Microsoft Foundry. Are classifier refusals listed there for Managed Agents, or just for regular message calls?**

Just for the Messages API, and that holds for both Foundry options, hosted on Anthropic and hosted on Azure. The same is true of Amazon Bedrock, Amazon Bedrock (bedrock-runtime) and Claude Models on Google Cloud, whether Anthropic managed or Google managed.

Managed Agents appears for classifier refusals on two platforms only, the Claude API and Claude Platform on AWS, and its status is beta on both. As background, safety classifiers are checks that run on requests and responses. When one declines a Messages API request, you receive HTTP 200 with `stop_reason` set to `refusal`.